Suppose an AWS account or a Google Cloud project runs a coding helper for your engineers, an assistant for your staff, or data analysis for you alone. In each case, the people served are you or your team. If Anthropic's Verification Portal asks about the account's purpose while you link it, the matching choice for this kind of work is **Internal use**.